A person can authenticate successfully through PingOne or PingFederate and still be denied their seat in a Claude Enterprise or Console organization. The cause is often a Ping Identity SSO/SCIM email mismatch: the SCIM provisioning path drew its email from one user attribute while the SAML/OIDC sign-on path drew from another. Because Claude pairs logins with seats by email and accepts only an exact string match, two differing values leave Claude unable to connect the login to the provisioned account.